An Enterprise Owner who doesn't want to run all of Claude Tag alone can hand off work broadly or channel by channel. For the setup of particular Slack channels, assign a channel manager. For most of the administration, give a member the `Claude Tag Admin` permission, which makes them a Claude Tag admin. That permission lives on a custom role. A current Admin who is moved to Custom leaves the built-in Admin role behind and needs further permissions added along with the new one.